A wedding-planning agent needs to remember each couple's choices. Its developer, working in raw HTTP on the Claude API, keeps the header that the agent calls already use, appends the new one for storage, and gets a `400` back from `/v1/memory_stores`.

The two beta headers can't be combined on that endpoint. For memory stores on the Claude API, `agent-memory-2026-07-22` takes the place of `managed-agents-2026-04-01`, and a request carrying both returns a `400` error. The memory store request should send only this:

```http
anthropic-beta: agent-memory-2026-07-22
```

Calls to `/v1/agents`, `/v1/sessions` and `/v1/environments` keep `managed-agents-2026-04-01`. A Claude SDK's beta namespace picks the right header per endpoint without manual work.

The rule changes on one platform: with Claude Managed Agents for Amazon Bedrock, memory store endpoints expect `managed-agents-2026-04-01` instead.